A claims technology lead at an insurer has to decide which Claude model handles which part of the department's work, from sorting incoming paperwork to weighing difficult cases.

Anthropic's cost guide of August 4, 2026, "A guide to cost visibility and control in Claude," matched the model family to types of work. It listed Fable for the hardest problems, Opus for long-horizon work and coding, Sonnet for everyday work and analysis, and Haiku for high-volume and routine tasks.

The lead does not have to pick only one. The guide said many organizations use several models, often on the same project. Its hypothetical example was an insurance company that might have a frontier model help an adjuster evaluate a complex commercial claim while Haiku tags and triages the documents feeding into it.